A wedding planner showcased a seating-chart tool, an artifact made in Claude, on her Claude profile last season. It now looks dated beside her newer work, and she wants it gone.

On her profile, she opens the artifact's three-dot menu and selects "Remove from profile." That takes it off the page, but it doesn't close off access: the artifact's link still works unless she makes the artifact private. Anyone who kept the link can go on opening the tool until she does that as well. Copies that other people already made may remain after removal. Claude profiles are in beta on Ultra plans, and someone who has since moved to Pro or Max can still remove artifacts from the profile page.